# Worked example: adding labels to a single-choice MCP elicitation field

A developer is writing a Model Context Protocol (MCP) server against version 2026-07-28. It uses `elicitation/create` in form mode, which shows the user a form in the client, to ask for one color.

## First version: plain values

Color names read well as they are, so the developer starts with `UntitledSingleSelectEnumSchema`, the schema for choosing one value with no display titles. It needs `type: "string"` and an `enum` array of strings. The members `title`, `description` and `default` are optional.

```json
{
  "type": "string",
  "title": "Color Selection",
  "description": "Choose your favorite color",
  "enum": ["Red", "Green", "Blue"],
  "default": "Red"
}
```

## Second version: values with labels

Later the server needs hex codes as its values, while the user should still see names. `TitledSingleSelectEnumSchema` covers this case. The type remains `"string"` and the same three members remain optional, but a required `oneOf` array takes the place of `enum`. Every entry has the shape `{ const: string; title: string }`.

```json
{
  "type": "string",
  "title": "Color Selection",
  "description": "Choose your favorite color",
  "oneOf": [
    { "const": "#FF0000", "title": "Red" },
    { "const": "#00FF00", "title": "Green" },
    { "const": "#0000FF", "title": "Blue" }
  ],
  "default": "#FF0000"
}
```

Within an option, `const` carries the enum value and `title` carries the label displayed for it. The top-level `title` has a different job: it names the whole field.

The `default` changed along with the options. It was `"Red"` while the names were the values, and it is now `"#FF0000"`, which is the `const` of the red option and not its label.